**Q: I'm mocking the user profile endpoints for my Go tests. I assumed updates are PATCH or PUT. What do create, read and update really send?**

Updates are a POST. In the Anthropic Go SDK, the beta method `client.Beta.UserProfiles.Update(ctx, userProfileID, anthropic.BetaUserProfileUpdateParams)` posts to /v1/user_profiles/{user_profile_id}. Reading a profile uses the same path with GET, through `client.Beta.UserProfiles.Get(ctx, userProfileID, anthropic.BetaUserProfileGetParams)`. Creation is `client.Beta.UserProfiles.New(ctx, anthropic.BetaUserProfileNewParams)`, a POST to /v1/user_profiles with no ID in the path. Your mock can serve one response shape for all three, because each returns `*anthropic.BetaUserProfile` with an `error`.

```go
// updateParams is your anthropic.BetaUserProfileUpdateParams
profile, err := client.Beta.UserProfiles.Update(ctx, userProfileID, updateParams)
if err != nil {
	return err
}
_ = profile
```